**Q: Replacing a Zoom app's client secret has its own dedicated API endpoint, right?**

Right. The Zoom Marketplace API rotates an app's client secret with a POST to a path that contains the app's ID:

```
POST /marketplace/apps/{appId}/rotate_client_secret
```

The operation ID is `RotateClientSecret` and the summary is "Rotate client secret". The Zoom plugin's Marketplace reference, in Anthropic's knowledge-work-plugins repository, lists it among the 23 operations under the App tag, with `https://api.zoom.us/v2` as the base URL. Because Zoom defines scope names per operation, the reference says to check the API Hub operation page for the exact scopes before implementation.